**Self-hosted environments, HIPAA, and zero data retention**

An organization that has zero data retention or HIPAA enabled should plan on its chats and Cowork sessions making tool calls that don't turn into server-run jobs. A Claude Code cloud scheduled task placed in a self-hosted environment behaves the same way, and other cases can too. The missing feature is MCP tasks, long jobs carried out by the Model Context Protocol (MCP) server, and a terminal session is the place for any tool that depends on them.